**I'm writing error handling for removing Claude Tag Bundle Domains. Which specific codes should I expect alongside an HTTP 400?**

The Delete Bundle Domain method in the beta Claude API has three error codes with status 400:

- `bundle_attachment_not_supported`
- `bundle_on_call`
- `domain_read_only`, which means that the Bundle Domain is read-only

Each one appears as the value of `error.details.error_code` in the response body, so branch on that field to tell the three apart. These are the method's own 400 codes. A request to `DELETE /v1/organizations/claude_tag/bundles/{bundle_id}/domains/{domain_id}` can also fail with the general Claude API HTTP errors, so keep a fallback branch.